"Connectors" in Claude Desktop shows the connected MCP (Model Context Protocol) servers and their tools. It is reached by clicking the "+" button at the bottom of the chat box and selecting "Connectors". A second place to check is Developer settings, listed under Desktop app, which displays connection status and gives access to the logs for any MCP servers.